**Oops: a project in our Claude Enterprise org carried `team` = `legal` for two weeks when it should have been `research`. Once I fix the tag, does the report move that spend over?**

It doesn't. With Claude Enterprise project tags (beta), usage in a claude.ai project counts toward the value that the project had when the usage occurred. A project tag is a category, called the tag key, paired with a value, and reports go by the value that was in place at the time.

In your case, the usage from those two weeks counts under `legal`, because that was the project's `team` value then. Usage that happens after you set `research` counts under `research`.